**Troubleshooting plugins and skills after Claude Code 2.1.340**

Authors and users of Claude Code plugins, skills, commands and agents can run into four symptoms that trace back to changes in version 2.1.340.

**An edit to a marketplace listing has not arrived.** For plugins from third-party marketplaces, most edits to the plugin's listing reach users only with a new version or a reinstall. An author can release a new version, and a user can reinstall the plugin.

**A plugin download fails.** One cause is an address rewrite, which git calls `insteadOf`, in the user's git template. Since 2.1.340, plugin downloads fail when git can't apply such a rewrite.

**A skill, command or agent is missing.** Check the size of its frontmatter, the block at the top of its file. If the item comes from a project or a plugin and its frontmatter is over 64 KB, Claude Code does not load it. The `/status` command names the file.

**A Bash command acts differently on Windows.** The release changed how Bash commands on Windows treat backslashes, so that the treatment matches Git Bash. Anthropic's changelog advises checking skills and instructions for commands that contain two backslashes in a row.

Windows users also received an improvement in this version that needs no action: memory use went down by about a quarter for each session.